`jq` can decode the JWT-SVID (SPIFFE identity token) that spiffe-helper keeps in a file for an Idira Secure Workload Access workload calling the Claude API through Workload Identity Federation. Run it where the workload runs:

```bash
jq -rR 'split(".")[1] | gsub("-";"+") | gsub("_";"/") | @base64d | fromjson
 | {iss, sub, aud, lifetime: (.exp - .iat)}' "$ANTHROPIC_IDENTITY_TOKEN_FILE"
```

The command takes the token's payload segment, base64-decodes it, and prints `iss`, `sub`, `aud` and a `lifetime` computed as `exp` minus `iat`.